**Q: Which CRM does the Enterprise Search plugin ship with?**

None. The CRM category of the Enterprise Search plugin in Anthropic's knowledge-work-plugins GitHub repository is marked "not pre-configured" in the plugin's CONNECTORS.md. It is the only one of the plugin's seven connector categories without an included server. Two products are listed as options for it: Salesforce and HubSpot. The category still has its own placeholder, `~~CRM`, which stands for whatever CRM tool the user connects. As with the other categories, any MCP server in the CRM category works, an MCP server being the connector that links a tool to the plugin.